**Q: I've used `alt=media` and `export` for a long time. What does `POST /files/{fileId}/download` add, and should I switch to it?**

In the Google Drive API v3, `POST /files/{fileId}/download` is a newer download method built as a long-running operation. Rather than returning content directly, it returns an `Operation` that you poll. The one endpoint handles two cases: it works for blobs, and it also exports Google Workspace files. Its params are `mimeType` and `revisionId`.

For synchronous downloads there is no call to switch. The endpoint reference in the google-drive-api skill, from the google-drive plugin in anthropics/claude-tag-plugins, says to prefer `?alt=media` on `GET /files/{fileId}` or `GET /files/{fileId}/export` in that case.